A product manager at an online furniture shop wants to switch new site features on and off and test them on shoppers. Her team already runs an open source platform for this, and she wonders whether Claude can work with it and who built the link between the two.

The Growthbook plugin in the Claude marketplace is meant for this. It is an MCP server, a connector through which an AI assistant interacts with an outside system, and that system is GrowthBook, an open source feature flagging and experimentation platform. The plugin is made by Ryan Feigenbaum. Its developer tier is Verified, and Verified plugins come from developers whose identity Anthropic has verified. To get it, she opens the Growthbook page in the Claude marketplace and chooses "Add to Claude."